**Reviewing a PR that defines a Managed Agents agent with an MCP server in Java. It has a name and a URL but no credentials at all. Did the author forget something?**

The agent definition is correct as written. In Claude Managed Agents (beta), an agent only declares its MCP server and holds no authentication for it. Credentials for the server's URL live in a vault, which is a store of credentials, and the session attaches that vault.

What you should look for in the PR is the session side:

```java
var session = client.beta().sessions().create(SessionCreateParams.builder()
    .agent(agent.id())
    .environmentId(environment.id())
    .asyncTools(BetaManagedAgentsSessionAsyncToolsEnabledParams.builder().build())
    .addVaultId(vault.id())
    .build());
```

The vault passed to `addVaultId` should contain the credential for the MCP server URL that the agent declares.